**Glossary for building on Claude Managed Agents with Claude Code**

**Claude Managed Agents (beta).** An Anthropic-hosted surface for stateful agents, with Anthropic-hosted tool execution, persistent agent configs, and per-session sandboxes.

**Agent.** The object that holds `model`, `system`, and `tools`. It is created a single time and afterwards referenced by its ID.

**Session.** What you start for every run. A session never holds `model`, `system`, or `tools`; those belong to the agent.

**Agent (once) → Session (every run).** The mandatory flow that follows from the two entries above.

**`managed-agents-2026-04-01`.** The beta header that Managed Agents requires. The SDK attaches it without any work from you on all calls under `client.beta.agents.*`, `client.beta.environments.*`, `client.beta.sessions.*`, and `client.beta.vaults.*`.

**`claude-api` skill.** An open-source Agent Skill bundled with Claude Code. It responds to ordinary requests such as "Build a streaming chat UI with the Claude API in TypeScript" and to subcommands such as the two below. In both styles it loads the documentation for the relevant language and steers the implementation with current API patterns and best practices.

```text
/claude-api migrate this code base to the latest Claude Opus model and re-tune effort
/claude-api managed-agents-onboard
```

**`managed-agents-onboard`.** The subcommand that scaffolds a new Managed Agent by interviewing you. Along the way it explains Agent configs versus Sessions and the mandatory flow, templates an agent config, configures environments and tools, and sets up the session loop. The end product is runnable code in your language.